**Q: I run campaigns on a bunch of different ad networks. Is there a single Claude plugin that handles most of them?**

OG Ads Manager, a plugin listed in the Claude marketplace, is built for that situation. Its listing says it lets you report on and manage nine ad platforms from Claude: Google Ads, Meta Ads, Microsoft Advertising, TikTok Ads, LinkedIn Ads, Apple Ads, Snapchat Ads, Reddit Ads and ChatGPT Ads. Managing means it can change an ad account as well as read data from it. According to the listing, each change to an ad account comes back as a preview first and is applied only after you confirm it.